The default limit on 11 write tools in Claude's Microsoft 365 connector applies to Team and Enterprise organizations that added the connector before November 9, 2026. Write tools are the ones that let Claude act in Microsoft 365, for example by sending email. Under the limit, users can't choose Always allow for these 11 tools, so they confirm each use in chat and Cowork. Anthropic will remove the limit on or after December 9, 2026. Organizations that have enabled HIPAA aren't part of that change.